Leila likes the analysis Claude produced on her marketplace's activation numbers, but the write-up does not sound like her team's usual reports. She also has fifteen minutes to review it and no idea which claims deserve the closest look.

Two habits improve a metrics narrative draft in Claude Cowork. First, she drops an example she likes into the working folder, the folder Claude reads from and writes to. Claude then matches that example's structure and voice. Second, she adds one instruction to her prompt:

```
flag anything you're not confident about
```

Claude's flags tell her where to look first when she reviews the draft. The example shapes how the narrative reads, and the flags direct her limited review time.